# Code review: a Claude Code launch script for a Linux team

The pull request adds an allow rule for `Glob` to a settings file and introduces this script:

```bash
claude
```

The author wants Claude to have the Glob tool (find files by name pattern) and the Grep tool (search file contents), and wants Glob to ignore build output listed in `.gitignore`.

**Comment 1: the allow rule won't bring the tools back.** Linux, like macOS and WSL, starts without Glob and Grep, and a settings-file allow rule doesn't change that. Name a tool at session start. One name in `--allowedTools` restores the pair, whereas `--tools` gives you just what it lists. The equivalent Agent SDK options work too.

**Comment 2: Glob will find the build output.** By default Glob disregards `.gitignore` and returns gitignored files next to tracked ones. Grep is the tool that skips them, unless Claude passes the file's path directly. Set the variable before launch.

**Comment 3: broad patterns can be cut off.** Glob sorts results by modification time and caps them. A pattern such as `**/*.js` covers every depth; if it reaches the cap, a truncation flag in the result lets Claude narrow the pattern.

**Comment 4: the search hook has a gap.** Our existing hook matches `Bash` calls. In Code Mode, code written by Claude can call Glob and Grep by default, so add checks for both tools.

Suggested script:

```bash
export CLAUDE_CODE_GLOB_NO_IGNORE=false
claude --allowedTools Glob
```